Each month, a product manager at a sheet-music library app asks an Owner to read out the state of the security review. She only needs to look, and the Owner wants nothing changed by accident.

**Can view** fits. It is a setting in the **Security posture** row on a custom role's **Admin permissions** tab, and it is the read-only level for the claude.ai Security posture page. With it, she can see the page but cannot attest (sign off), clear an attestation, or turn the page off and on. The role takes effect only if her role type on the Members page is **Custom**, and the row is not available on a HIPAA-ready Enterprise plan.

Read-only does not mean a reduced view of comments. **Can view** shows her every comment that the page displays to an Owner, including other members' comments and older ones.